**How to start a worker classification in the employment-legal plugin**

The worker-classification skill belongs to the employment-legal plugin in Anthropic's claude-for-legal repository on GitHub. It tests a proposed working arrangement against the applicable jurisdiction's tests, classifies it as employee, independent contractor, temp or vendor, and points out where the intended structure does not match the facts. Use it only for engagements that have not started, and take existing relationships to counsel.

**1. Recognize the request.** The skill is meant for prompts such as "we want to bring on a contractor", "is this a vendor or a temp" and "how should we classify this person".

**2. Invoke the skill.** Type the command and, optionally, describe the arrangement:

```
/employment-legal:worker-classification
We want to bring on a data scientist for 6 months, working out of our
SF office, using our tools, embedded in our analytics team.
```

Running `/employment-legal:worker-classification` with no description also works, and the skill then asks for details.

**3. Pick a matter, if matter workspaces are on.** The skill checks `## Matter workspaces` in the practice-level CLAUDE.md configuration file. For in-house users the feature is disabled by default, so the skill uses practice-level context and this step does not arise. If it is enabled and no matter is active, either say `practice-level` or run:

```
/employment-legal:matter-workspace switch <slug>
```

**4. Find the output.** With an active matter, the skill loads that matter's `matter.md` for matter-specific context and overrides, and it writes outputs to `~/.claude/plugins/config/claude-for-legal/employment-legal/matters/<matter-slug>/`. Claude is instructed never to read another matter's files unless `Cross-matter context` is `on`.